Millions of classroom interactions a week make API stability important, according to a staff data scientist at a K-12 AI platform built on Claude. In his experience, an Anthropic model upgrade does not force the company to rearchitect the way it communicates with the models, since everything keeps working as it did before. For that reason Chris Rohlfs of MagicSchool said his team feels and appreciates "Anthropic's leadership in API design."